Indexing lag on the Activity Feed of Anthropic's Compliance API is the interval between an activity occurring and that activity becoming available to queries. The documented value is 1 minute: a recorded activity can be queried within 1 minute of happening. Security posture activities are an exception, since they can need longer than 1 minute before a query returns them. The lag holds for both ways of consuming the feed, window polling and cursor-driven incremental reads.